**We keep files in Box and iManage and sign through DocuSign. A colleague told me Claude for Legal connects to all three. True?**

Your colleague is right. Claude for Legal (anthropics/claude-for-legal) includes MCP connectors, which are data connectors to outside systems, and its README sorts them into two groups. The general productivity group has Slack, Google Drive and Box. The legal-specific group has Ironclad, DocuSign, iManage, Everlaw, CourtListener "and more," so those five names are not the full list. Box falls in the first group, while iManage and DocuSign fall in the second. Connectors are also one of the things the README suggests tuning to the way your team works.